### Route list for Claude Tag Bundle credentials

*No SDK, raw HTTP. Routes and return values for Claude Tag credentials, please.*

Prefix each path with `https://api.anthropic.com/v1/organizations/claude_tag/bundles/{bundle_id}`:

| Request | Result |
| --- | --- |
| `POST /credentials` | Adds a credential, returns it |
| `GET /credentials` | Paginated list of the Bundle's credentials |
| `GET /credentials/{credential_id}` | One credential |
| `POST /credentials/{credential_id}` | Updates the credential, returns it |
| `DELETE /credentials/{credential_id}` | Deletes it, returns its ID in `bundle_credential_id` |

Adding and updating share the `POST` method, and the credential ID in the path tells them apart. Send an Enterprise Admin API key and the Claude Tag API headers with each request. The Claude Tag API is in beta, for Claude Enterprise organizations only.